Lena shortened a prompt in her recipe-planning agent, reran her tests once, and saw the slowest tasks finish a second sooner. She is about to announce the win.

Claude API latency measurements are noisy enough to produce that gap with no change at all. In the Claude Cookbook's latency guide (November 2, 2026), the unchanged baseline, Claude Opus 5.5 at medium effort on 154 tasks, was run three times. Its p90 time to last token (TTLT, the wait for the full response) came out at 10.6s, 11.2s, and 12.2s, a spread of 1.6 seconds. The p50 values were 6.0s, 5.9s, and 6.4s.

For that reason the guide calls a change significant only when a bootstrap test puts it at p < 0.05. Lena should run both versions for several rounds and apply the same test before reporting an improvement.